**`compose/keep-names.sh`: when and where to run it**

`compose/keep-names.sh` ships in each new self-hosted Claude Managed Agents archive and writes your database and volume names to `.env`, letting the upgraded Docker Compose stack find its data. Run it from the old stack's Compose directory, the one with `docker-compose.yml`, while that stack is up. `<directory>` is the full path holding the archive, and `<archive>` is its name without `.tar.gz`:

```bash
releases="<directory>"
tar -xzf "$releases/<archive>.tar.gz" -C "$releases" &&
sh "$releases/<archive>/compose/keep-names.sh" && cp .env compose.config.yaml "$releases/<archive>/compose/"
```

Should any command fail, resolve the error before editing the new files.